**My own MCP server and hosts: covered or not?**

*We wrote an MCP server and run parts of the stack on our own machines. Does hardening the agent's settings harden those as well?*

It does not. The security settings of Claude Managed Agents (beta) leave four things untouched:

1. The permissions of a key
2. Your custom tools
3. Your MCP servers
4. Your self-hosted infrastructure

Your server and your machines are items three and four, so securing them is your work. For keys, narrow the permissions at the service that issued each one, because the Managed Agents settings do not limit them. A key that can read every customer's orders keeps that power even when it is stored in a vault.